Some corporate teams need to use Claude on Amazon Bedrock but don't want to manage IAM roles, account-level permissions or AWS credentials themselves. The `bedrock-runtime` endpoint has an alternative for this case: the caller presents a token rather than AWS credentials. This option is bearer token authentication, and both Anthropic's SDK clients and the `ant` CLI can use it.